`gcp_base_url` is a manifest parameter for the Claude Office add-ins in Excel, PowerPoint, Word and Outlook. It takes the Vertex AI direct connection, in which users sign in with Google and the add-in calls Google Cloud Vertex AI, and routes it through a gateway or proxy that the organization operates. Its value is the gateway's base URL with the API version included, and HTTPS is required:

```
https://ai-gateway.example.com/vertex/v1
```

This matches what an admin would set as `ANTHROPIC_VERTEX_BASE_URL` for Claude Code.